**Q: Odd one: a colleague's install was refused with "not in the allowlist", but mine installed fine and then wouldn't load. We both depend on plugins from another marketplace. Same cause?**

Quite possibly. In Claude Code, both symptoms appear when the dependency's marketplace is missing from `allowCrossMarketplaceDependenciesOn` in the root marketplace's `marketplace.json`, the root being the marketplace that hosts the plugin being installed. Where the dependency is declared decides the symptom.

If it's in the marketplace entry, `claude plugin install` refuses, names the field to set, and prints a message containing:

```
Dependency "audit-logger@your-shared-marketplace" (required by deploy-kit@your-marketplace) is in marketplace "your-shared-marketplace", which is not in the allowlist
```

If it's in `plugin.json`, the install completes without the dependency and the plugin then fails to load. A dependency already enabled at the same scope skips the check.